**Q: I figured server-side compaction on the Claude API was a black box: it summarizes however it likes and I have nothing to do or tune. Is that right?**

Not quite, on either count. According to the Claude Cookbook on context engineering (published March 20, 2026), server-side compaction produces a compaction block, and you serialize that block back to keep the long conversation going. You also have influence over the summary, because the default compaction prompt can be replaced with one that preserves what your agent needs.

Compaction distills the context window into a high-fidelity summary, so it helps to check the result. The cookbook does this by probing what survives the summary, using probe questions about its research corpus.